**Q: New to the Claude Console. Where do I click to hook up a bucket that belongs to one of our customers for Enterprise Frontier Safeguards?**

For Enterprise Frontier Safeguards (EFS, in beta on Claude Platform), start on the Console's Data retention page at `https://platform.claude.com/data-controls/retention`.

1. Make sure **Organization** is selected at the top of the page.
2. Under **Storage destinations**, follow **Connect storage**.
3. In the dialog box, select **Use this storage destination exclusively for one of your customers**, and select the customer's user profile.
4. When you reach **Create in AWS** (Amazon S3) or **Create in Google Cloud** (Google Cloud Storage), give your customer what that step shows.

Steps 3 and 4 are the two additions for a customer's bucket. Don't skip the profile, because it can't be added later.